**Q: I think the claude-tag-plugins CLA covers whatever I submit later too, and not only today's patch. Is that right? And does Anthropic commit to anything on its side?**

That's right. Under the claude-tag-plugins Individual Contributor License Agreement (CLA) v2.2, you accept the terms for the Contributions you submit to Anthropic, "present and future."

Anthropic makes a commitment in return. It agrees not to use your Contributions in a way that is contrary to the public benefit, or in a way that is inconsistent with its bylaws. The bylaws that count are the ones in effect at the time of the Contribution.